Two volunteers are testing a video feature for a community book club app. One has started a room and is waiting in it, but the other keeps being turned away with the message "Session not found".

The troubleshooting reference for the Zoom Video SDK, part of the partner-built Zoom plugin for Claude in the anthropics/knowledge-work-plugins repository, covers this error among the ways that joining a session can fail. It names a topic mismatch as the possible cause: the topic supplied by the person joining differs from the topic of the session. The solution it gives is to verify that the topic matches exactly. The volunteers should put the two topic values side by side, the one used on the first device and the one used on the second, and correct any difference before trying to join again.